**Which history do I send while the summary is still in flight?**

*I fired off the compaction request and a new user message arrived. Should I already trim the old messages, since they're about to be replaced anyway?*

Not yet. While an on-demand compaction request is running on the Claude API (beta `compact-2026-09-04`), keep taking turns against the full history: append the new message and send everything as usual. Do not edit anything already sent, so no early trimming or rewriting. The swap happens on the first request after the `compaction` block (the signed summary) arrives. At that point, drop exactly the messages you sent for compaction from the front and put the block first. Everything appended in the meantime stays, thinking included.